**The Admin API keys page in the Claude for Government organization admin portal**

**Admin API keys** became the name of a page in the Claude for Government organization admin portal in release 2026.11.10.2. It replaced the page previously called **Compliance API**. Keys that already existed kept working after the change, while keys created on the page from then on started with a different prefix.